Agent identity tokens from a self-hosted Claude Managed Agents server, the signed JWTs that name an agent, let any holder act as that agent at the token's audience until expiry. Send them only to MCP servers run by an operator you trust. In the `agent_identity` settings, the `urls` listed for each `audience` restrict where the server sends a token. A gateway that receives one should never pass it on, and should call every tool using its own credential.